After a company-wide cloud decision, a ski-resort concierge bot has to move from the Claude API to Microsoft Foundry. The bot currently sends only each guest's newest messages and lets the server keep the rest of the chat, and its developer fears having to go back to full uploads.

That behavior comes from message threads, which keep a conversation on the server for a short time. They are supported on four platforms, with beta status on each:

- Claude API
- Claude Platform on AWS
- Claude Models on Google Cloud (Anthropic managed)
- Microsoft Foundry

Microsoft Foundry is on the list, so the design survives the move. The bot keeps adding `thread` to its Messages API requests and keeps sending the required beta header `message-threads-2026-08-12`. None of the four platforms offers the feature outside beta, and threads are not eligible for zero data retention or HIPAA.